Dmitri runs the network for an engineering group and wants to stop sessions from sending their own login headers to outside services. His first idea is to delete `Authorization` from all traffic.

`SELF_HOSTED_AGENT_PROXY_STRIP_HEADERS` on the self-hosted Agent Proxy removes a session's listed headers from every request the proxy decrypts, so it should name only headers that no tool in the sessions needs. A tool that depends on a stripped header can break.

`Authorization` carries an extra consequence. Stripping also applies to calls to the Anthropic API, so if Dmitri lists `Authorization`, he must register runners directly. If his only aim were to hide the value from Anthropic's check, stripping would be unnecessary, because the proxy removes the `Authorization` value from every check. Before editing the variable and restarting the proxy, he should confirm which headers his tools rely on.